While writing a small HTTP client for a language-learning startup's internal tools, a developer hard-codes one base URL and appends every path to it. Invites work, yet the call that sets Google Cloud encryption settings for a single user profile points at the wrong address.

In a Claude Console organization, the Admin API's sensitive actions are requests that can change access, weaken protections, or move data. Their paths almost all begin with `https://api.anthropic.com/v1/organizations`, so the shorthand `POST /invites` expands to this:

```
POST https://api.anthropic.com/v1/organizations/invites
```

One request breaks the pattern. The user profile data controls call does not live under `/v1/organizations`, and its path is:

```
POST /v1/user_profiles/{user_profile_id}/providers/google/data_controls
```

The client should prepend the organizations base to every other sensitive action and build this one path separately.